The Bolta for Social Media plugin in the Claude marketplace lists four items under "What's included." The first is Bolta, a connector that connects to mcp.bolta.ai. The other three are components named bolta, clearing-house and community-triage. Per the listing, bolta runs social media work in Bolta, clearing-house advises on items waiting for the user's approval, and community-triage sorts waiting comments and mentions.